**The default `thinking.display` setting and Claude Sonnet 5.5 progress notes**

At its default value, `thinking.display` leaves the text of Claude Sonnet 5.5's progress-update blocks empty. Progress-update blocks are the `thinking` blocks that carry the model's longer user-facing notes between tool calls. If a client renders nothing but `text` blocks, it can therefore appear silent throughout a long agentic turn. Chat interfaces feel the effect most, along with any other product in which the user watches the model's work as it happens.